`tres-import-contacts`, a skill in the TRES Finance plugin for Claude Code, tells the user about two cases in which a contacts file yields nothing to import. The first is an empty file, one that has headers but no data rows. The second is a file in which every row has a blank Contact Name, which the skill says probably means the unfilled template was uploaded by mistake.